Following up with existing customers, retaining them and upselling to them can be delegated from a Claude conversation, and so can product launches, ad campaigns on Google and Meta, and posts for a blog or social media. Items that would be sent, posted, published or launched need the user's own approval first. The AI growth agent that takes on these jobs is Revnu, and Claude passes them along through the Revnu connector.